**Q: When did Claude Managed Agents get a way to run agents on a timer, and is it generally available yet?**

Anthropic announced the feature, called scheduled deployments, on June 9, 2026. It launched in public beta rather than general availability, and it is offered for API accounts. A scheduled deployment runs a Claude Managed Agents agent on a cron schedule, meaning a recurring timetable such as nightly or weekly, and the agent starts a new session each time the schedule fires. The Claude changelog entry for the launch is titled "Run Claude Managed Agents on a schedule" and is filed under the Engineering department with a Beta label.